**The argument of `ant beta:sessions connect`**

A session ID is what `ant beta:sessions connect` expects as its argument, and it must identify a Claude Managed Agents session in your workspace. There are three places to copy it from: the response returned when the session was created, the output of `ant beta:sessions list`, and the Claude Console. The command, which requires `ant` CLI 1.32.0 or later, looks like this:

```bash
ant beta:sessions connect sesn_011CZkZAtmR3yMPDzynEDxu7
```